`npm.cmd` and `claude.cmd` are the `.cmd` launchers on Windows that do the same job as `npm.ps1` and `claude.ps1`. PowerShell's execution policy doesn't cover them, so calling them gets around the `running scripts is disabled on this system` error that can block Claude Code under npm, with the policy left unchanged. Another route skips npm altogether and uses the PowerShell installer, which installs a binary rather than a `.ps1` script:

```powershell
irm https://claude.ai/install.ps1 | iex
```